**How to run the writes after an approved TRES match**

The tres-invoice-bill-matching skill in the TRES Finance plugin for Claude Code pairs a ledger sub-transaction with an ERP invoice or bill. Once the user approves the summary, Claude is to run up to three mutations in a fixed order and report the result of each.

**First, match.** `matchApAr` always runs. It links the records, so a failure here makes the next two calls moot.

**Second, align the fiat value, only if the user opted in.**

```graphql
mutation AlignFiat($id: String!, $newFiatValue: String!, $currency: String) {
  setManualFiatValue(id: $id, newFiatValue: $newFiatValue, currency: $currency) { success }
}
```

Send the sub-transaction ID as `id`. Put the invoice or bill's `origAmount` in `newFiatValue` as a string, for example `"123.45"`, and set `currency: "usd"`. An error about a "locked period" signals that the accounting period holding the transaction is closed; report that to the user and do not try to force the write.

**Third, ask about syncing.** The question "Sync this transaction to {erpName} now?" is asked every time. According to the skill, a sync shows up in the ERP and is harder to reverse than the match, which is why it has a gate of its own. On an explicit yes, run:

```graphql
mutation Sync($txIds: [String]!, $entityType: String!) {
  syncSpecificTransactions(transactionIds: $txIds, entitySourceType: $entityType) { status }
}
```

`entitySourceType` takes the same value as the `entityType` used in the match call.

**When any of the three fails,** show the error text unchanged and offer another attempt.